**Tools that Anthropic provides for Claude**

A developer working with the Messages API usually begins with tools of their own design. Anthropic also provides tools, and the Claude Academy course "Tool use with the Messages API" turns to them after showing how to make existing tool use reliable, responsive, and cheaper to run. The course is meant for developers whose tool use already works, and it covers three such capabilities.

The *code execution tool* lets Claude run Python. It pairs with the Files API: the developer uploads files through the Files API, and Claude runs Python on those files. An application that needs calculations done on an uploaded data file is a candidate for this tool.

The *web search tool* lets Claude search the web. A developer who adds it can limit it to the sites they choose, so an application meant to draw on a particular set of websites can restrict searches to that set.

*Computer use* lets Claude operate a desktop app, and it does so through the developer's program. Trying it takes more preparation than the other techniques in the course. Besides the API key from a Claude Console account that any hands-on trial requires, it takes a desktop in a container and the developer's own code to drive that desktop.

The choice among the three follows the task. Running Python on uploaded files points to the code execution tool, finding information on selected websites points to the web search tool, and working inside a desktop application points to computer use.